**Can I filter skill text out of what the user typed?**

*Building a viewer for Compliance API session transcripts. I'd like separate panes for files, artifacts, and skills too.*

In local sessions (on users' machines), the transcript gives you no marker for that. Skill content appears when the client sends it as message content, and it isn't distinguished from other user text. Remote (cloud) transcripts include skill content as well.

For the other panes, parse the tool calls. File names and text file contents surface through tool-call inputs and outputs, and generated artifact content sits inside tool-call inputs. Each `tool_use` input and each `text` entry in a `tool_result` is truncated to 10,000 bytes by default, so long files may be partial.